Breaking down language barriers in global meetings and automatically generating culturally nuanced communications were uses of Claude that Zoom was exploring at the time of Anthropic's case study. They belonged to a planned expansion of the Zoom AI Companion assistant centered on cross-cultural communication. The stated goal was an AI-first productivity hub that adapts to each user's unique needs, as described by Zoom Chief Technology Officer Xuedong Huang.